Before approving a teammate's edit to the studio's Google Cloud setup, a platform engineer at a small game developer wants to know what it will do to spending. She would also like suggested savings to be put in place without entering each one by hand.

Followrabbit, a plugin in the Claude plugin marketplace, covers both wishes according to its listing. It reviews changes for their cost impact on GCP (Google Cloud Platform) infrastructure, which answers her question about the teammate's edit. It also auto-applies savings recommendations, which addresses the manual work. The plugin does these two jobs using the followrabbit CLI, a command-line interface that shares its name. The listing summarizes the plugin this way: "GCP cost optimization: review changes for impact and auto-apply savings using followrabbit CLI."